To find a particular ID in the v2.0 Microsoft Entra token that an AKS pod obtains by `client_credentials` exchange before calling the Claude API, work from the value to the claim. The managed identity's object ID shows up twice, in `oid` and `sub`. Its client ID, the same string as the pod's `AZURE_CLIENT_ID`, is in `azp`. The tenant ID sits in `tid`. The client ID of the app registration representing the Claude API audience is in `aud`. This Entra Workload Identity layout matches that of tokens on the managed identity path.